On Claude Sonnet 5.5, `between_tools` is the `thinking` type that turns thinking off:

```json
{"thinking": {"type": "between_tools"}}
```

Three conditions apply: effort is `high` or below, `thinking` holds no other field, and effort does not change per message. Leaving thinking on at a lower effort is the alternative. The Claude API returns a 400 when `between_tools` goes to any other model or is used at `xhigh` or `max` effort, and in those cases `thinking` should be omitted.